On the Claude API, one list of nineteen models covers mid-generation advice, whether a developer uses Managed Agents or the Messages API. It holds Claude Haiku 5.5 and 4.5; Claude Sonnet 5.6, 5.5, 5 and 4.6; Claude Opus 5.6, 5.5, 5, 4.8, 4.7 and 4.6; Claude Fable 5.2, 5.1 and 5; Claude Mythos 5.2, 5.1 and 5; and Claude Mythos Preview. The feature these models support, in beta on both APIs, is the advisor tool, through which a faster executor model consults a higher-intelligence advisor.